The code `authorization_check_unavailable` calls for a timed retry. A Claude Admin API Create Workspace request that attaches your Amazon S3 bucket under Enterprise Frontier Safeguards (beta) can return it, in which case no workspace was created. Read the `Retry-After` header, wait that many seconds, and send the request again. Five other codes also mean that the workspace wasn't created: `approval_required`, `baa_confirmation_required`, `human_review_on_with_external_storage`, `transcripts_storage_required` and `grant_required`.